**Q: AI Fluency for Scientists: what skills do I walk away with?**

The Claude Academy course AI Fluency for Scientists (beta) names three abilities that you should have by the end:

1. Getting help analyzing sensitive data without sharing the data itself.
2. Asking for answers you can check, meaning the code, the assumptions and the sources are shown to you.
3. Handing off a whole workflow, and testing whether you can trust the result.

It teaches these over 40 short lessons, about 3 hours altogether, and most lessons are exercises you run in Claude. The intended learners are working scientists in the life sciences, and no AI experience is needed to start.